**How `mcp_server_url` is compared with `mcp_servers[].url`**

In Claude Managed Agents (beta), `mcp_server_url` sits on a vault credential and `mcp_servers[].url` sits in an agent definition. The platform pairs a credential with an MCP server by comparing these two values, but only after normalizing each one. Normalization lowercases the scheme and the host, removes a default port, and removes trailing slashes. Whatever remains has to refer to the same server: a credential whose URL has another path, another subdomain or a non-default port is not matched to the agent's server.